Before her team starts asking an AI assistant about sales, a finance lead at a skincare retailer has one worry. She has sat through meetings where two people brought different numbers because one report cut off the day at another hour or showed amounts in different money. She wants to know what the assistant's answers would be based on.

The listing for the Triple Whale plugin in the Claude marketplace addresses this directly. It says that every answer is grounded in the user's Triple Whale data and scoped to three things: the user's store, timezone and currency. The stated purpose is that Claude "works from the same source of truth your team already trusts."

For her, the listing's claim means that questions asked through the plugin are answered from her company's Triple Whale data, for her store, in its timezone and its currency.